# Troubleshooting: Claude for PowerPoint won't run or won't work with a file

Claude for PowerPoint is the add-in that brings Claude into PowerPoint for Pro, Max, Team, and Enterprise plans. These entries cover cases where it stops before doing any work.

**The add-in does not run at all.**
Check the PowerPoint version first. The add-in does not run on PowerPoint 2016 or 2019 under a perpetual or volume license, on PowerPoint for iPad, on PowerPoint for Android, or on older builds of Microsoft 365 PowerPoint that fall below the SharedRuntime threshold. Move to a supported version: PowerPoint on the web, PowerPoint on Windows with a Microsoft 365 subscription at build 16.0.13127.20296 or later, or PowerPoint on Mac version 16.46 or later with macOS 13.3 or later.

**Claude runs but does not work with one presentation.**
On an Enterprise plan, your organization can block Microsoft Purview sensitivity labels in Claude. While blocking is on, Claude does not work with any presentation that carries one of the blocked labels. Check which label the deck has.

**An attached file does not upload.**
The same Enterprise blocking feature covers attachments. A file with a blocked sensitivity label is not uploaded.

**The deck's label does not seem to be a blocked one, yet Claude still declines.**
With blocking on, Claude has to be able to read the presentation's label. When it cannot read the label, it does not work with that presentation, which is the same outcome as for a blocked label.

Label blocking is available on Enterprise plans, so the last three entries apply to Enterprise organizations that have turned it on.